# Worked example: checking that a skill stays out of unrelated requests

A Claude Code plugin has a skill in `skills/commit-writer`. The author wants a `claude plugin eval` case, `ignores-unrelated-request`, that fails if Claude invokes the skill for a prompt that has nothing to do with commits.

The case already has a grader on the reply. The author adds a second file under `graders/`:

```markdown
---
type: tool_used
tool: Skill
input_match: '"skill"\s*:\s*"(?:[\w-]+:)?commit-writer"'
min: 0
max: 0
arm: both
---
```

Grader frontmatter sets a `type`, here `tool_used`. Of the optional fields, `arm` decides how the grader is scored against the no-plugin baseline. The author could also add `weight` to make this check count for more of the run's score.

The `arm: both` line is what makes the check count. A case normally runs in two arms, with the plugin and without it, and in that mode Claude Code drops certain graders from the score. Every `tool_used` grader whose `tool` is `Skill` is among them. Setting `arm: both` has the grader scored in both arms, which is the right choice for a "must not invoke the skill" check using `min: 0` and `max: 0`.

The opposite setting, `arm: with-only`, adds a grader to the excluded set. That set also holds `regex` graders with `target: mock_calls` and `llm` graders with `focus: mock_calls`, when each mocked server in the case is declared by the plugin.

One exception applies to small cases: if all of a case's graders are in the excluded set, Claude Code scores them normally, since nothing else would be left.